**Q: A text document was deleted from one of our projects. I assumed the Compliance API's upload activity would give me its title and uploader. Will it?**

You get the uploader but not the title. For a deleted text project document (an ID of the form `claude_proj_doc_...`), the `claude_project_document_uploaded` activity record still tells you three things: who uploaded the document, when the upload happened, and which project received it. The document's name is not part of that record.

Use this record when metadata is all you need. The document's own content and metadata endpoints respond with a 404 `not_found_error` once it is deleted, with the message `No project document found with the provided id.`